**Three checks before sending the first request**

To have one script loop over many lookups without a model round trip for each, check three items in your Claude API request. First, is the code execution tool listed in `tools`, at version `code_execution_20260120` or later? Second, does every tool that the script needs declare a code execution caller? Third, is the user message included? With all three, a supporting model such as `claude-opus-5-6` can use programmatic tool calling. Claude Haiku 4.5 accepts that tool version but does not support the feature. In Python, the two tool-related pieces are:

```python
{"type": "code_execution_20260120", "name": "code_execution"}  # entry in tools
"allowed_callers": ["code_execution_20260120"]  # key in each code-callable tool
```